**Incident review: fallback credit tokens rejected after a routing change**

*Background.* The team uses fallback credit, a beta feature (`fallback-credit-2026-07-01`) in which a refusal's token lets a retry on another Claude model avoid paying twice to cache the conversation. A new router began spreading traffic between Amazon Bedrock and the Claude API.

*First failure.* Refusals from Amazon Bedrock were sometimes retried through the Claude API. Each of those retries returned a 400:

```text
fallback_credit_token: was issued on a different platform
```

Tokens don't carry across platforms. The choices were to retry where the token was issued or to drop it, and the router now pins a retry to the issuing platform.

*Second failure.* Some pinned retries used another account's credentials and got a 400 `invalid_request_error` ending in `this account`. On Amazon Bedrock, and on Claude Models on Google Cloud (Google managed), those words replace the ending of `fallback_credit_token: does not belong to this organization`. Reusing the refused request's credentials cleared it.

*Third failure.* A few retries were rejected as not matching the refused request. An engineer suspected the router's JSON serializer, which reorders keys and strips spaces. That theory was wrong, because neither key order nor whitespace affects the match. Logging both bodies and both sets of betas (the `anthropic-beta` headers) showed a beta that only the first request had sent.

*Follow-up.* The router now records the request ID of every refusal next to the request ID of its retry. Support needs both IDs to look into a fallback credit problem.